# Worked Example: Auditing the Auth Setting on Three MCP Inspector v2 Setups

Three developers run the MCP Inspector's web backend, the Node server behind its browser app. Each sets `DANGEROUSLY_OMIT_AUTH`, the variable that can remove the API token check.

**Setup A: loopback bind**

```bash
DANGEROUSLY_OMIT_AUTH=false
```

Auth stays on. Just two values switch it off, `true` and `1`, and anything else keeps the guard in place.

**Setup B: loopback bind, with `ALLOWED_ORIGINS` configured**

```bash
DANGEROUSLY_OMIT_AUTH=1
```

Auth is off. The developer assumes that the origin allow-list compensates, but `ALLOWED_ORIGINS` only blocks other web pages from driving the backend. A script, curl or any non-browser client sends no `Origin` header and bypasses that check altogether. The token was the real guard against such clients. With it gone, anything that reaches the port can start processes as the developer and use any OAuth token held by the Inspector.

The `Host` header allow-list does not fill the gap either. It runs ahead of all routes, `GET /` included, and returns `403` unless `Host` is a loopback name, an IP literal, the bind host, an `ALLOWED_ORIGINS` hostname or an `MCP_INSPECTOR_ALLOWED_HOSTS` entry. Its job is to keep a DNS-rebinding page from loading the page and reading the token. A script addressing the backend by IP literal passes it.

**Setup C: bound to a LAN address for teammates**

```bash
DANGEROUSLY_OMIT_AUTH=true
```

This is the combination never to use: omitted auth with a non-loopback bind. The fix is to remove the variable and give teammates access through a real access-control boundary, meaning an SSH tunnel, a private network or an authenticating reverse proxy.